**How many same-named plugins get their hooks loaded in Claude Code?**

The answer is one. Claude Code counts by manifest name (the `name` a plugin declares in its manifest), so two enabled plugins from different marketplaces that share that name can't both contribute hooks. This limit covers the two kinds of plugin hooks: only one of the copies gets its `hooks/hooks.json` registered, and only one of them has its hooks module loaded.